`managing-databases` is an Agent Skill name written in gerund form, a verb ending in -ing followed by its object. Anthropic's Skill authoring guidance suggests considering this pattern because it clearly describes the activity or capability that the Skill provides. `processing-pdfs`, `analyzing-spreadsheets`, `testing-code` and `writing-documentation` follow the same shape. The value goes in the `name` field of the YAML frontmatter in the Skill's `SKILL.md` file, and that field accepts only lowercase letters, numbers and hyphens.

```yaml
name: managing-databases
```